**Our compaction step writes a recap and places it at the top of the conversation. Since that recap uses tokens, I've been adding it to the spent total that I subtract for `remaining`. Correct?**

No, leave the recap out. In a Claude task budget (beta, header `task-budgets-2026-03-13`, on supported models such as `claude-opus-5-6`), `task_budget.remaining` is `total` minus the usage of messages your code has removed from the history. The recap isn't removed. It's part of what you send, and the server counts those tokens against the budget itself.

The same rule covers any other content still present in your messages, such as a recent tool call and its result that survived the compaction. Only removed messages belong in the spent figure.